Round five of tuning a bicycle-repair assistant never started. Round four had touched the grader file by mistake, and the eval runner now refuses to go on. The shop's developer, annoyed, asks whether the loop could simply clear such blocks by itself in future.

It must not. In `/claude-api hillclimb`, which improves a Claude app against a fixed eval, the eval scaffold has a harness-integrity gate: the runner hashes its harness files and exits with code 2 when the hash has changed. A round that edits a listed harness file, by accident or through a proposal from the analyzer subagent, stops the next run until the user has seen the diff and said OK.

The `--approve-harness` flag records the accepted hash. It belongs to the user and is never passed from an unattended round. The developer reads the diff and runs the flag himself if he accepts the edit.